A mobile app developer has a long wish list for automating Claude Code and is unsure where to begin. Meanwhile he still runs his code formatter by hand every time Claude writes a file. Anthropic's December 11, 2025 article on configuring Claude Code hooks, the custom shell commands that run automatically on session events, advises: "Start with one simple hook that solves an actual friction point in your workflow." It names the PostToolUse formatter hook as a good first choice because the feedback is immediate and visible. Such a hook handles formatting automatically after file changes, which removes his manual step. He can add it to `.claude/settings.json` in the repository and use the matcher `"Write|Edit"` so that either tool triggers it. Once that hook works, the article suggests expanding based on what he learns.